**Q: So the `Stop` hook in plugin-dev's `code-quality` sample finds its script through `${CLAUDE_PLUGIN_ROOT}` instead of a hard-coded path?**

Correct. The `Stop` hook in `hooks/hooks.json` of the sample `code-quality` plugin, from the plugin-dev plugin in anthropics/claude-plugins-official, uses `${CLAUDE_PLUGIN_ROOT}` as the portable path to the plugin's own script. Its entry has the matcher `".*"` and a single command hook:

```json
{
  "matcher": ".*",
  "hooks": [
    {
      "type": "command",
      "command": "bash ${CLAUDE_PLUGIN_ROOT}/hooks/scripts/validate-commit.sh",
      "timeout": 45
    }
  ]
}
```

The hook's type is `"command"`, its `timeout` is 45, and it runs `validate-commit.sh` from the plugin's `hooks/scripts/` folder with `bash`.